**The sample Security posture queries have no time range. What do I add?**

*They can't be meant to scan everything on every run.*

The range is left out of the queries on purpose, and you supply it. Unless a rule says otherwise, run it over the time since its last completed run, and measure that span by `stored_at`, meaning when your security information and event management (SIEM) system stored the activity. Don't measure it by `created_at`. An activity from the Claude Compliance API Activity Feed can arrive late, so its `created_at` may fall in a period that an earlier run already covered, and a window based on `created_at` would skip it. The rule for bursts of attestation changes says otherwise: it counts by `created_at` over all stored activities, and uses storage time to decide which groups alert.